**Self-check quiz: Resumable Messages on the Claude API**

These questions concern Resumable Messages, a beta (header `resumption-2026-10-08`) in which a request that enables the feature can pause and a later request can continue the same turn using a token from `stop_details.resumption`. It supports models such as `claude-mythos-5-2`, `claude-opus-5` and `claude-haiku-5-5`.

**1. A response stops at `server_timeout` with no `available` token. Is the turn lost?**
Not necessarily. The absence of a token rules out resuming with one, but the feature's troubleshooting guidance covers how to continue a turn that has no token. The same guidance covers repairing a request that fails.

**2. Where does a developer learn whether a field may differ between a paused request and the one that resumes it?**
In the request rules of Resumable Messages, which specify the fields that can change across a turn's requests. One related warning concerns `incomplete_content`, the list that shows the unfinished block: it is informational, and its items must not be sent back in `messages`.

**3. Name the four features that have special rules when combined with Resumable Messages.**
They are the SDK, tools, message threads and the Message Batches API.

**4. An agent uses client tools inside message threads. How many of those rule sets apply?**
At least two apply, because tools and message threads each have their own rules. If the agent is written with the SDK, the SDK's rules apply as well, and if its work is submitted through the Message Batches API, so do the batch rules.

**5. Can an application on Amazon Bedrock use the feature through Converse?**
No. On `bedrock-runtime` the beta is reached through InvokeModel only, and on Amazon Bedrock it isn't available in AWS GovCloud.